A missing tag in Claude's output doesn't crash the ticket classifier that Anthropic shows in Python for the Claude API. Suppose the reply contains a `<summary>` but no `<intent>`: the function returns the summary next to an empty intent. The reverse case leaves the summary empty. This fallback comes from the `if ... else ""` guard placed on each regular expression match, `intent_match` and `summary_match`.

```python
intent_match = re.search(r"<intent>(.*?)</intent>", summary_and_intent, re.DOTALL)
intent = intent_match.group(1).strip() if intent_match else ""
```